An analyst at a property company asks Claude, through an internal app on Google Cloud's Vertex AI, about the same building survey twice: once at nine in the morning and again after lunch. The app's developer had promised that repeated content would be faster and cheaper, yet the afternoon request shows no such gain.

The promise referred to prompt caching, in which Claude writes its processing of an input to a cache and reads it back when identical content arrives again. The gap between the two requests is the problem. According to the Claude Academy course "Claude with Google Cloud's Vertex AI", the cache has a short lifespan and only lives for 5 minutes, so a pause of several hours is far too long.

The analyst benefits by asking the survey questions together within that short window, with the survey text matching exactly on every request.